Every morning Henrik waits for a slow-starting connection to his issue tracker before typing his first message in Claude Code. He fears that a late arrival will force the whole conversation to be reprocessed.

If tool search defers his session's MCP tools, which is the default on supported models, he can stop waiting. In that mode Claude Code keeps the tool list from the conversation's first request for the whole conversation. An MCP server that connects or disconnects mid-session therefore doesn't disturb the prompt cache, the saved processing of earlier content.

His tracker's tools still become usable. A server that finishes connecting after the first request supplies them as deferred definitions, which Claude loads on demand. This holds only with deferred tools: when tool search is off or unavailable, a server connecting mid-session invalidates the cache.